Performance reviews from prior years may be laid out differently from a newly built campaign dashboard. Making them consistent does not mean giving up what they contain. A marketer can attach those past analyses in a follow-up message and ask Claude to reorganize them into the current template. The original data and insights are kept, and Claude changes the structure so that all the dashboards line up.